**I've got backoff set to 1s doubling to a 60s cap. Which Compliance API server errors should I keep out of that loop?**

Your schedule is the right one for a 500 without `x-should-retry: false` and for 502, 503, 504, and 529 responses. Exclude a 500 that carries `x-should-retry: false`, since it is deterministic, along with these 503s:

- A small set of local session 503s, which depend on an organization's settings or encryption key rather than on load.
- A 503 whose `error.details.error_code` is `deletion_not_run` and that carries `x-should-retry: false`.
- A 503 with the code `organization_data_location_unknown`.
- A Security posture 503, which can keep recurring for one organization.

For a 503, then, the status alone isn't enough; inspect the endpoint, error code and headers before retrying.